**Selecting a CMEK key during workspace creation on Claude Platform on AWS**

Workspace creation on Claude Platform on AWS lets you select a customer-managed encryption key (CMEK), but attaching fails at that point when the key's policy lists workspaces. Such a policy has no way to list a workspace that doesn't exist yet. The working order is to create the workspace without the key and then add the workspace to the key policy.